A product manager ships a training portal to a large manufacturer. All of the customer's traffic passes through a company proxy that her team cannot change, and trainees there never get the grid of faces or the sharper video. She has to decide what the product should promise.

For this case, the partner-built Zoom plugin for Claude (in anthropics/knowledge-work-plugins on GitHub) gives guidance in its Zoom Meeting SDK Web reference. When the environment cannot be cross-origin isolated, for example because of an enterprise proxy or incompatible embeds, it says to treat gallery view and HD features as best-effort and fall back gracefully. Isolation here means that the browser reports `crossOriginIsolated === true`.

This is the third of the reference's three steps. The first two are serving the required COOP/COEP headers and avoiding embeds that break isolation. If isolation remains impossible, her portal should not guarantee gallery view or HD.